**A move from Sonnet to Opus that drops reasoning**

Switching a conversation from Claude Sonnet 5.6 to Claude Opus 5.5 leaves the Sonnet reasoning unread, though the reverse move keeps the Opus thinking blocks usable. Apart from Sonnet 5.6's own blocks, the two models accept the same recent sources: Opus 5.5, Opus 5, Sonnet 5.5, and Haiku 5.5. Reasoning from Opus 5.6, or from the Fable and Mythos models, is dropped on either one, and the request goes through without an error.